A developer who created a Managed Agents deployment with only an agent ID string can still learn which agent version it runs, because the response from the beta Claude API's `POST /v1/deployments` reports a concrete one. The number appears as `version`, beside `id` and `type: "agent"`, in the returned `agent` reference. Whether the deployment has been archived shows in the same object: a null means it has not been, a date-time gives the moment it was, and that field is `archived_at`.

```json
"agent": {"type": "agent", "id": "<agent_id>", "version": 1}
```